**Should I mark every `tool_result` in a batch with `cache_control`?**

*Claude's computer use tool often sends several actions in one turn, and I tagged each result to be thorough.*

That wastes breakpoints. Within a batch action (several computer tool calls in a single turn), multiple `cache_control` breakpoints behave as one, yet every one of them counts toward the limit of four.

For effective prompt caching in a computer use loop on the Claude API, spend the four this way. Place one after the system prompt and tool definitions. Place up to three more on the most recent turns, one per turn, each on that turn's last `tool_result` block. Move those recent-turn breakpoints forward every turn so they follow the end of the conversation.